# Decision guide: stopping or slowing MCP events, by delivery mode

SEP-3415, the Model Context Protocol Events extension proposal created 2026-10-05, has three delivery modes. Poll is request/response through `events/poll`. Push is a long-lived `events/stream` request. Webhook registers a callback URL with `events/subscribe` under a TTL (time to live) that the client refreshes. The kill switch differs for each.

| Situation | What the client does |
| - | - |
| Poll | Stops polling |
| Push over HTTP | Aborts the request stream |
| Push over stdio | Sends `notifications/cancelled` |
| Webhook, must end now | Calls `events/unsubscribe` |
| Webhook, can end later | Stops refreshing and lets the TTL expire |
| Webhook with no expiry | Must unsubscribe explicitly |

**Is the webhook stop urgent?** Choose `events/unsubscribe`, which terminates the subscription immediately. Ceasing to refresh ends it only when the TTL is reached.

**Was the subscription granted without expiry?** Waiting will never end it, because no TTL runs out. An explicit unsubscribe is the only client-side exit.

**Is the server unauthenticated?** Then only the poll and push rows can apply. Unauthenticated servers may offer those two modes but not webhook. They also apply whichever subscription policy they like, up to accepting all subscriptions.

**Is the goal less traffic and not a full stop?** In poll mode the server controls frequency dynamically through `nextPollMs`, and clients SHOULD respect that value. An enterprise deployment may add its own rate limits on top.